**5,430 tokens after eight large tool calls**

A total of 5,430 tokens, split into 4,751 in and 679 out, was all that one Claude API response consumed right after eight `get_expenses` calls had pulled Q3 expense line items for an engineering team. The figure comes from a Claude Cookbook run with `claude-sonnet-4-6` dated November 24, 2025, and it describes that single response in that example. The count stayed small because the eight calls came from code Claude had written, which printed only a summary. Calling tools from code this way is known as Programmatic Tool Calling.